"Our agreement says nothing gets stored, so we're covered either way," an engineer at a concert-ticketing company tells his lead. He plans to send all venue-FAQ traffic to Claude Opus 5.6 on Friday.

Which agreement it is decides the outcome. Claude Opus 5.6 requires 30-day data retention unless the organization is eligible to use it with zero data retention (ZDR). Enterprise Frontier Safeguards ZDR allows the model. Every other ZDR arrangement goes by the name Legacy ZDR, and the ticketing company's turns out to be one of those.

Legacy ZDR doesn't extend to Claude Opus 5.6 for all organizations. Some must get approval, and some must accept terms first. The engineer should confirm eligibility under Legacy ZDR before any traffic moves, since a Claude API request that misses the retention requirement returns a 400 error.